Anika is building a virtual cooking class site. During a demonstration she wants the chat panel out of the way, and she wants it back for questions afterward, all driven by her own code.

The Zoom Video SDK UI Toolkit (Zoom's ready-made video chat components) has methods for controlling visibility. One method hides everything and takes no argument. Four pairs show or hide a single component, covering controls, chat, users and settings, and each of those takes a container:

```javascript
uitoolkit.hideAllComponents();

uitoolkit.showControlsComponent(container);
uitoolkit.hideControlsComponent(container);

uitoolkit.showChatComponent(container);
uitoolkit.hideChatComponent(container);

uitoolkit.showUsersComponent(container);
uitoolkit.hideUsersComponent(container);

uitoolkit.showSettingsComponent(container);
uitoolkit.hideSettingsComponent(container);
```

These names come from the Zoom plugin's reference in Anthropic's knowledge-work-plugins repository. Anika calls `hideChatComponent` when the chef starts cooking and `showChatComponent` when the question period opens.